Teachers using a curriculum planner often interrupt a worksheet-generation job halfway and ask for a different one. After enough of these in one session, the Claude Managed Agents (beta) agent reports that it couldn't start the new job.

Each job is a dynamic workflow run, and a session can have 10 runs open at once by default. Idle runs count, and an interrupt ends no run, so the abandoned jobs still hold their places. A start at the limit is refused: the agent's tool call gets an error, no run is created, and a `workflow_run.error` event arrives with `workflow_run_id: null` and `error.type: "max_workflow_runs_error"`.

The planner can watch for that error type and ask the agent to stop the runs nobody needs, or wait for their `workflow_run.status_ended` events (a paused run might not end by itself). There is no limit on runs over a session's life.